**Q: Am I right that calling Zoom's REST API from my server carries more risk than reading data through the Apps SDK?**

Yes, by the ratings in the Zoom Apps security guide from the partner-built Zoom plugin (`anthropics/knowledge-work-plugins`), which describes three data access layers. The server-side REST API reaches the full Zoom API (users, meetings, recordings), is authorized by OAuth access tokens, and is rated medium risk for its broader data access. The contextual SDK covers meeting context, user info and UI controls, is authorized through `config()` capabilities, and is low risk because it is scoped to the current context. The third layer, `X-Zoom-App-Context`, provides user identity and meeting info through client secret decryption and is also low risk, as read-only identity.